The Kauneonga plugin for Claude, made by Kauneonga LLC, covers three kinds of answering service work according to its Claude marketplace listing. Users can check their messages. They can set up follow-up To Dos. They can also update who is on call and how those people are reached. All of this is done from Claude, and users do it with their own client portal login.